Key rotation can be enforced for a job that gathers Claude usage data: choose a key expiration while creating its Console Admin API key. That key should be dedicated to the job, held in a secrets manager and rotated on a regular basis. A Claude Console organization can also skip the long-lived key altogether and have the job receive short-lived tokens for the beta Usage and Cost Analytics API. The mechanism is a Workload Identity Federation rule carrying the `org:admin` scope.